**Confirming a tool call, then seeing the budget pause**

You receive `requires_action`, send a confirmation or tool result, watch the status turn `running` with no model request, and then get `budget_reached`. That sequence can occur in a Claude Managed Agents (beta) session at its spend cap. List cost may still climb while open work finishes, a call you allowed at the cap included, although new tool calls are blocked. The behavior belongs to sessions with async tools, where the cap is tested before every tool call as well as before model requests.